Event deltas arrive on the session event stream of Claude Managed Agents. What they carry is a live preview of the text of the agent's response, delivered during the period when the model is still generating that text. An application that listens to the stream can therefore display part of a reply before the model has finished producing it.